The `timeout` option in the Anthropic TypeScript SDK has a side effect beyond limiting each attempt: setting it turns off the SDK's check for long requests. That check estimates a non-streaming Messages request's duration from `max_tokens` and, above 21,333, throws an `AnthropicError` without sending the request. Any `timeout` value disables it, whether the value is set on the client or on the request.